**How should we restructure so thinking blocks stop failing?**

*Our Claude Mythos 5.1 integration on the Claude API rewrites the system prompt mid-conversation and keeps hitting "bound to a different conversation". We want a design fix, not a flag.*

Make the integration append-only: add to the end of the conversation rather than altering what came earlier. There are three parts.

1. Find the change. The 400 can name it, and `/claude-api preserved-thinking-migration` in Claude Code, run in your repository after `claude update`, finds where your code makes it.
2. Stop making it, or new conversations can get the error too. Send an update at the end of the conversation instead of rewriting earlier content.
3. For each conversation already running, keep sending the `system` and `tools` from its last successful request.